A food-truck fleet's operations app shows managers a menu of uploaded Claude instruction bundles. To keep labels from clashing, the developer appends a random suffix to each one, producing entries like "Daily Prep Sheet 7f3a".

The suffix is unnecessary. Each bundle is a custom Agent Skill on Claude Platform, and its label is the optional `display_name` set at creation. An explicit value can run up to 255 characters and does not need to be unique within the workspace, so the taco truck's Skill and the noodle truck's Skill may both be called "Daily Prep Sheet". Requests refer to a Skill by its `skill_id`.

If `display_name` is left out, it is derived from the `name` in the Skill's `SKILL.md` frontmatter, a field limited to 64 lowercase letters, numbers and hyphens.